Optiver faces two pressures when it connects to a new exchange. The trading firm can't quote on an exchange until the connection exists, so each week spent building it has a cost. An error in the connection, however, can send unintended orders to market. Optiver therefore treated getting a connection right as more important than getting it live sooner, and any faster process had to clear the same quality bar as before.